**Question:** New to this. Does the size of what I send to Claude affect speed, and what if I really need all of it?

**Answer:** Yes, it does. Latency on the Claude API depends on how many tokens the model has to process, so one simple lever is to send fewer input tokens. Start by checking whether each task uses everything in your prompt.

If every input token is necessary, the next best option is to store them server-side. The Claude API offers two ways: prompt caching, which stops the same prompt prefix from being reprocessed on every call, and message threads, which avoid resending the conversation. The order to try is cutting first, then caching or threads for whatever has to stay.